**Q: On WSL, Claude Code's searches crawl and sometimes miss matches I know are there. I assumed slow disks could only make search slower, not less complete. What's going on?**

Both symptoms can come from the same cause. WSL (Windows Subsystem for Linux) has disk read performance penalties when you work across file systems, and in Claude Code these may lead to slow searches and to fewer matches than you expected.

Three remedies are available. Make searches more specific by naming directories or file types. If possible, keep the project on the Linux filesystem (`/home/`) and off the Windows filesystem (`/mnt/c/`). You can also consider running Claude Code natively on Windows instead of through WSL.